The rename from `cma-onprem` to `cma-server` applies to self-hosted Claude Managed Agents releases after 0.15.0. When you upgrade from 0.15.0 or earlier, update each script, import, and alert that names a command or an SDK helper package. Docker Compose users who keep their own Compose files or mounted files have a related task. They need to update the earlier Compose paths, because otherwise the new stack doesn't find those files.